**`client.messages.batches.results` (Anthropic TypeScript SDK)**

`results` is the method on `client.messages.batches` that fetches the results of a message batch in the Anthropic TypeScript SDK. The first argument is the batch's ID and the second is a parameters object. It sends GET /v1/messages/batches/{message_batch_id}/results, and the type attached to what it returns is `MessageBatchIndividualResponse`.

```ts
client.messages.batches.results(messageBatchID, { ...params })
// -> MessageBatchIndividualResponse
```